Under the catalog-listings skill in Anthropic's anthropics/commerce-agents repository, the copy Claude proposes is a finished title or description, "approvable unchanged". It should say what the item is, who it is for, and what the listing record shows is notable. The skill permits a strong claim only where one of the listing's attributes backs it, and it tells Claude to leave out any superlative with nothing behind it.